**Q: I'm new to building Zoom apps with Claude. Is there somewhere in the Zoom plugin that tells me which OAuth scope each Zoom API call needs?**

Yes. The partner-built Zoom plugin in Anthropic's knowledge-work-plugins GitHub repository keeps a granular OAuth scopes reference inside its oauth skill, at `skills/oauth/references/granular-scopes.md`. The file is a series of tables that pair each Zoom API endpoint with the granular scopes it needs, and it cites https://developers.zoom.us/docs/integrations/oauth-scopes-granular/ as its origin. Under the Zoom Account heading you will find tables for Dashboards, Data Requests and Information Barriers, along with others such as Accounts, Roles and Survey Management. One row, for example, pairs the Get chat metrics endpoint with `dashboard:read:chat:admin`.